**Q: Filling in a model lifecycle spreadsheet. What date goes in the "deprecation announced" column for Claude Haiku 3.5?**

Enter December 19, 2025, the day Anthropic announced the deprecation of Claude Haiku 3.5.

If the spreadsheet has a retirement column, that date is different. The model (`claude-3-5-haiku-20241022`) was retired on February 19, 2026, after which requests to it on the Claude API returned an error. At that retirement it remained available on Amazon Bedrock and Google Cloud, and Anthropic recommended upgrading to Claude Haiku 4.5.